**Q: I've always believed that a duplicate HTTP header means only one copy counts. So repeating `anthropic-beta` on a Claude request would lose betas, right?**

That depends on where the request goes. The Claude API reads every `anthropic-beta` header it receives, so this:

```http
anthropic-beta: feature1
anthropic-beta: feature2
anthropic-beta: feature3
```

has the same effect as this:

```http
anthropic-beta: feature1,feature2,feature3
```

Your belief does hold for Claude Models on Google Cloud (Google managed). That platform reads only one `anthropic-beta` header and ignores the rest, so betas named in the other headers don't take effect. When you call it, put all the beta names into a single header, separated by commas.